The retry loop in a community radio station's playlist-blurb generator keeps firing, and every attempt against the Claude API comes back with the same text:

```text
Your credit balance is too low to access the Anthropic API. Please go to Plans & Billing to upgrade or purchase credits.
```

Requests return this message when the organization's credit balance is exhausted. The station's Claude Console organization was funded only by the monthly API credits included with a Claude Max plan, and those are spent, so requests stay stopped until the next monthly credits arrive. The developer can wait for them, or purchase credits or turn on auto-reload on the Console's Billing page (`platform.claude.com/spending/billing`). For an organization invoiced through Anthropic sales, usage beyond the included credits is billed as usual.